A paid plan is the requirement for having Claude act inside the Chrome browser. Pro, Max, Ultra, Team, and Enterprise each include the extension that does this, Claude in Chrome. Three surfaces offer it: Claude Code, Claude Cowork, and the side panel in Chrome. The choice of model is open, since every public Claude model works with the extension. Enterprise users see the classic side panel, rather than one running as a Cowork session, until an owner turns on both Claude in Chrome and Cowork in the cloud.